**Q: Checking my mental model: a Claude Code subagent's file reads and tool output stay out of my main session's context, right?**

Right. When Claude spawns a subagent through the Agent tool, the subagent gets a fresh context window of its own. It can do as much work as it needs, then synthesizes its results so that only the final report returns to the parent. The intermediate tool noise stays in the child's context.

Anthropic's April 15, 2026 guide to Claude Code session management says subagents tend to work well when you know in advance that a chunk of work will generate a lot of intermediate output you won't need again. It names codebase search, verification and doc writing as examples.